A community college advisor named Marcus keeps a sticky note of rules for students who ask how to study with AI: "don't cheat, check it, think first." The list feels random, and he wants a small framework that students can remember.

Claude Academy's AI Fluency for Students course offers one in its lesson "AI as a learning partner". It applies the 4Ds to learning: Delegation, Description, Discernment and Diligence. Delegation is keeping sight of what one is trying to learn and choosing AI systems designed for education. Description is steering the AI to tutor or coach instead of handing over answers. Discernment is honestly judging whether learning is happening. Diligence is following academic policies and being able to explain and stand behind all work. Marcus can replace his note with those four words and a line for each.